Between an AI application and a program that serves context, something has to keep the connection and bring the context back so that the application can use it. In the Model Context Protocol (MCP), the application is the host and the program is the server. The component that maintains the connection and obtains the server's context on the host's behalf is the MCP client.